Claude Sonnet 5's literal reading of prompts has two visible effects, and the literalism is particularly strong at lower effort levels of the Claude API's effort parameter. An instruction given for one item is not silently extended to other items, and requests that were never made are not inferred. A developer who wants broad application has to state the scope, for example:

```text
Apply this formatting to every section, not just the first one
```